# Delegating versus consulting in Claude Managed Agents

Two kinds of help available to an agent in Claude Managed Agents (beta) are easy to confuse. With delegation, the agent hands a task to a subagent and reads the report. With consultation, the agent asks an advisor model for guidance and continues to do the work itself. Both run as threads in the session, but they follow different rules.

| Question | Advisor |
| --- | --- |
| Is it a subagent? | No |
| Does `list_agents` show it? | No |
| Can `send_to_agent` deliver a follow-up message to it? | No |
| Who may consult it? | The primary thread only, never a subagent |
| Do its threads count toward the 25-child-thread limit? | No, they are exempt |
| Do its threads appear in the session's thread list? | Yes |

In that list, an advisor thread reports the primary thread as its `parent_thread_id`, and its `agent` field reads `{"type": "advisor", "model": ...}` with the configured model filled in.

The input differs as well. Whenever the primary thread consults, the advisor receives that thread's conversation so far. The input grows as the session does, so late consultations in a long session use more input tokens than early ones.

Either `multiagent` type supports both kinds of help. The API accepts `coordinator` and `multiagent_20261001`, and each allows delegation to subagents that you list and consultation with an advisor. What `coordinator` lacks is the ability to start workflow runs (programs that run many agents in the background) and the ability for the agent to define subagents itself. On Amazon Bedrock, `coordinator` is the only accepted type, and advisor models are not available.